Most Claude Managed Agents code in PHP lets the client find its credentials in the environment. The exception is a program that must inject a specific key. Even there, the key should not be typed into the file as a literal; in the snippet, `$key` holds a value that the program obtained at run time. The Anthropic PHP SDK accepts it through the constructor's `apiKey` argument:

```php
use Anthropic\Client;

$client = new Client(apiKey: $key);
```